The `customer-zdr-eligibility` subcommand of the `claude-api` Agent Skill assists with writing code that checks which end customers are eligible for zero data retention (ZDR). It needs the latest version of Claude Code, and three situations make it unavailable:

- Claude Code runs through a cloud platform.
- Claude Code runs through a Claude apps gateway.
- Telemetry is off.

```text
/claude-api customer-zdr-eligibility
```